Before each release, a moving company's developer wants a preflight script that catches bad operation definitions for its dispatch agent. The operations come from an internal MCP (Model Context Protocol) server and are declared as custom tools, meaning tools the company's own code runs, on a Claude Managed Agents agent (beta, header `managed-agents-2026-04-01`).

The script should test four things, because the Managed Agents API accepts a declaration only when they hold:

- Each tool's `name` is unique within the agent.
- Each `description` is present and non-empty.
- Each `input_schema` contains no reference keyword such as `$ref` anywhere, and no `oneOf`, `anyOf`, or `allOf` at its top level.
- The agent's `tools` array has at most 256 entries, counting one per wrapped tool and one for the built-in toolset.

Where a definition breaks a rule, the developer renames, trims, or inlines it before creating the agent.